# AgentWorks and Agentic SOAR Compared

CrowdStrike Charlotte AI, CrowdStrike's agentic security analyst, is made up of turnkey CrowdStrike agents, AgentWorks and Agentic SOAR. The turnkey agents are supplied by CrowdStrike. The other two components do different jobs: AgentWorks is for creating custom agents, and Agentic SOAR is for coordinating agents. SOAR stands for security orchestration, automation and response.

| | Charlotte AI AgentWorks | Charlotte Agentic SOAR |
|---|---|---|
| Role in Charlotte AI | Custom agent development | Cross-platform orchestration and natural language interactivity |
| What it is used for | Building, testing, deploying and managing security agents | Orchestrating an agentic security workforce |
| Method | Defenders work in natural language and write no code | Security automation is combined with agentic reasoning |

**AgentWorks.** A defender who builds an agent in AgentWorks does three things in natural language: sets the goals, defines the data and controls how the agent behaves. The Claude Marketplace listing for Charlotte AI says that any team can use AgentWorks to build, test, deploy and manage "trusted security agents."

**Agentic SOAR.** The same listing describes Charlotte Agentic SOAR as joining "the precision of security automation with the adaptability of agentic reasoning." It gives each half a separate purpose. Structured logic, it says, ensures consistency and control. Mission-ready agents "think, decide and act in real time," which the listing presents as the source of agility.